The Freshservice plugin for Claude includes tools for tickets, agents and assets. Its Claude marketplace listing names four ticket tools, two agent tools and one asset tool:

- Tickets: `createTicket`, `fetchTicket`, `updateTicket`, `fetchTickets`
- Agents: `fetchAgent`, `fetchAgents`
- Assets: `fetchAssets`

Among these seven, only the ticket group has tools whose names begin with create or update.